**People are logging in to Claude Cowork and running sessions, which is lovely, but finance asked me whether it's worth the money. What do I show them?**

Four measures address whether a Claude Cowork rollout is paying off. Hours re-allocated per week is self-reported, so you collect it from users. Named wins per cohort records specific successes in each group. Workflows now running on Claude tracks the processes that have moved over. A cost-to-value comparison sets what you spend against what you get, which speaks most directly to finance's question. The aim is to look beyond "time saved" and show whether Cowork is being used for work that matters, with answers that improve week over week.